**Text box, picture and connector compared**

The PowerPoint XML Reference in the Pitch Agent plugin's pitch-deck skill (GitHub repository anthropics/financial-services) shows three kinds of slide element with different outer tags. Its patterns are meant for reading and adjusting existing elements, with creation left to python-pptx where an API exists.

| | Text box | Picture | Straight connector |
|---|---|---|---|
| Outer element | `<p:sp>` | `<p:pic>` | `<p:cxnSp>` |
| First child | `<p:nvSpPr>` | `<p:nvPicPr>` | `<p:nvCxnSpPr>` |
| Distinctive setting | `<p:cNvSpPr txBox="1"/>` | `<a:picLocks noChangeAspect="1"/>` in `<p:cNvPicPr>` | `<a:cxnSpLocks/>` in `<p:cNvCxnSpPr>` |
| Geometry | `prst="rect"` | `prst="rect"` | `prst="line"` |

All three declare geometry through `<a:prstGeom prst="..."><a:avLst/></a:prstGeom>`, the same element that takes `downArrow` for a down arrow and `chevron` for a chevron.

Their content differs. A text box has `<a:noFill/>` and keeps its words in `<p:txBody>`, which opens with `<a:bodyPr wrap="square" rtlCol="0"><a:spAutoFit/></a:bodyPr>` and `<a:lstStyle/>` before the paragraphs.

A connector is drawn by `<a:ln w="12700">` with a solid fill color, and it runs horizontally when `<a:ext>` has `cy="0"`.

A picture gets its image through `<p:blipFill>`, which pairs `<a:blip r:embed="rIdLogo"/>` with `<a:stretch><a:fillRect/></a:stretch>`. The logo example is positioned at x=10800000, y=200000 in EMUs (914400 per inch), the top right of the slide.

The picture also depends on an entry in a second file. Its `r:embed` value must match the `Id` of a relationship in `ppt/slides/_rels/slideN.xml.rels`:

```xml
<Relationship Id="rIdLogo" 
  Type="http://schemas.openxmlformats.org/officeDocument/2006/relationships/image" 
  Target="../media/logo.png"/>
```

According to the document, invalid XML or an absent relationship can corrupt the whole presentation file.